# Code review: a CI setup script for Claude Code on Claude Platform on AWS

The script below is meant to send a CI runner's Claude Code traffic to Claude Platform on AWS, the Anthropic-operated Claude API with AWS authentication. The runner has an IAM role attached.

```bash
export CLAUDE_CODE_USE_BEDROCK=1
export AWS_REGION=us-east-1
```

**Comment 1: nothing turns the platform on.** Claude Platform on AWS is opt-in. Having AWS credentials in the environment does not activate it, so the script needs `CLAUDE_CODE_USE_ANTHROPIC_AWS=1`.

**Comment 2: the Bedrock variable must go.** Amazon Bedrock and Microsoft Foundry take precedence in Claude Code's provider routing. Unset `CLAUDE_CODE_USE_BEDROCK`, and unset `CLAUDE_CODE_USE_FOUNDRY` too if the runner has it set.

**Comment 3: the workspace ID is missing.** `ANTHROPIC_AWS_WORKSPACE_ID` is required. Claude Code attaches it to each request as the `anthropic-workspace-id` header.

**Comment 4: keep the region line.** For CI and automation, the setup is an IAM role with permission to invoke the Anthropic service plus `AWS_REGION`. The AWS credential chain finds the role automatically. Please confirm that the attached role has that permission.

**Comment 5: no URL is needed.** Claude Code computes the base URL from the region as `https://aws-external-anthropic.{region}.api.aws`, and it resolves the region with the same precedence it uses for Amazon Bedrock. `ANTHROPIC_AWS_BASE_URL` exists for overriding the URL directly.

Revised script, with the sample workspace ID to be replaced by the team's own:

```bash
unset CLAUDE_CODE_USE_BEDROCK
unset CLAUDE_CODE_USE_FOUNDRY
export CLAUDE_CODE_USE_ANTHROPIC_AWS=1
export ANTHROPIC_AWS_WORKSPACE_ID=wrkspc_01ABCDEFGHIJKLMN
export AWS_REGION=us-east-1
```